Reviewing a colleague's draft rules for the Claude Office add-in, Arturo can't tell which ones hit every user and which hit only certain files. He needs to know before the university department's manifest goes out.

In `access_policies`, the JSON array of allow/deny statements that gates add-in features, the `resource` field decides this. A statement with no `resource` applies everywhere, exactly like a `disabled_features` entry that turns a feature off for everyone. A statement with a `resource` is scoped to matching documents, identified by Purview sensitivity label or, for the open document, by file path.

This one blocks the add-in only on open files carrying a given label, with `<guid>` replaced by that label's GUID:

```bash
access_policies='[{"effect":"deny","action":"addin.access","resource":{"type":"open_file","identifiers":[{"type":"mip_label_guid","equals":"<guid>"}]}}]'
```